# Checklist: protect your Claude for M365 work before the next Windows update

Claude for M365 keeps chats, uploaded skills and settings on your own device. Microsoft 365 for Windows Version 2608 and 2609, the September and October 2026 updates, can make Office open the add-in on an empty storage folder, and later updates can do so as well. The add-in then lists no earlier chats or skills, shows blank Instructions (and blank Writing style in Outlook), and may ask you to sign in or repeat first-run setup. While Anthropic works with Microsoft on this, keep your own copies.

**Instructions**
- [ ] Create a document for your settings text.
- [ ] In every Office app where you use Claude, open **⋮ > Settings** and copy what appears under **Instructions**. One app's copy does not cover another, because each app has its own.
- [ ] In Outlook, add the text under **Writing style**.

**Conversations**
- [ ] For each conversation worth keeping, choose **⋮ > Download Transcript**.
- [ ] Expect a file to read, since it cannot be loaded into the add-in again.
- [ ] Check transcripts of long conversations, where some earlier messages can appear as summaries.

**Skills**
- [ ] If the add-in connects to claude.ai with your Claude account, hover over each uploaded skill in the **Skills** menu and click **Save to claude.ai**, the cloud icon.
- [ ] If you are in Claude for Government or a third-party platform deployment, including one managed from the Enterprise Admin Console, that icon is absent. Keep the file you uploaded.
- [ ] In those same deployments, open **Edit skill** for any drafted or edited skill and copy its text.